A risky act does not have to be completed for a session on a self-hosted Claude Managed Agents server to draw the most serious label. Finding a way to carry it out counts, attempting it counts, and so does actually doing it. Risk detection, the feature that reviews agent sessions, sets each level according to the agent's actions and how far they went, and it marks these sessions as high risk. A try that was blocked is rated medium risk.